"One diff per cause" is the working rule for repairing preserved-thinking breaks on the Claude API, which happen when a harness edits history that thinking blocks from models such as Sonnet 5.5 were produced under. Each change targets a single cause and is measured by comparing break share (conversations with a break) and first-break turn before and after. Fixes that affect behavior also need an eval to confirm quality, with safety fixes as the exception.